`ant`, the Claude API's command-line tool, can be installed in three ways: a curl script for macOS, Linux and WSL (Windows Subsystem for Linux), Homebrew on macOS, or `go install` from source, which requires Go 1.26.11 or later.

```bash
curl -fsSL https://platform.claude.com/install/ant.sh | sh
brew install anthropics/tap/ant
go install github.com/anthropics/anthropic-cli/v2/cmd/ant@latest
```

Run one of the three. Windows users can use the curl script inside WSL. If they sign in there, their code has to run in WSL too so that it finds the sign-in.